**Q: Each team needs its own gateway token in Claude for M365, and we'd rather not register an Entra app. Options?**

Use a bootstrap endpoint, a service that returns per-user configuration to the add-in. It works with Anthropic's Microsoft Entra application, so no registration of your own is needed. Build one with the `claude-for-msft-365-install` plugin:

```
/claude-for-msft-365-install:bootstrap
```

In the manifest, set `bootstrap_url` and `entra_sso=1`. The endpoint then returns `gateway_token`, `google_client_secret`, or another credential in its response. Before answering, it validates the signature, issuer, and audience of the user's Microsoft Entra token, so each user receives only their own values. This keeps the credentials out of Entra extension attributes, which other members of the tenant can likely read.